**Checking model references when upgrading anthropic-sdk-ruby**

Two releases matter to a Ruby project that names old Claude models. An upgrade that crosses 1.23.0 (2026-02-19) picks up the deprecation of haiku-3. An upgrade from 1.2.0 or earlier also crosses 1.3.0 (2025-07-28), the release in which the Anthropic Ruby SDK dropped a set of older deprecated models, so code referring to them is worth reviewing.